A 3x reduction in code churn and savings of millions of dollars across the software development lifecycle were two outcomes reported for enterprise customers using autonomous, Claude-powered software engineering systems. Both results appeared in a customer case study published by Anthropic, which attributed them to the Droids built by Factory, a company founded in 2023.